To classify a claude.ai project for reporting, an organization states two things: which category it means and which code applies within it. The category might be `cost_code`, and the code might be `CC-4410`. In Claude Enterprise, the category half is the tag key, shown in claude.ai under the shorter word "tag", while the code half is the value. Placed together on a project, the pair forms a project tag, a beta feature.